**Validating a native build with computer use**

Computer use in the Claude Code CLI lets Claude compile a macOS or iOS app and verify it in one pass. After making changes, send a prompt like this:

```text
Build the MenuBarStats target, launch it, open the preferences window,
and verify the interval slider updates the label. Screenshot the
preferences window when you're done.
```

Claude runs `xcodebuild`, launches the app, interacts with its UI, and reports the findings. The feature needs macOS 14 or later and an interactive session. It is available on Pro, Max, and Ultra plans and in public beta on Team and Enterprise.